To allow, question, or refuse a tool call in Claude Code before it runs, a script prints a decision as JSON and exits 0. This output asks for confirmation, and `allow` or `deny` can take the place of `ask`:

```json
{
  "hookSpecificOutput": {
    "hookEventName": "PreToolUse",
    "permissionDecision": "ask",
    "permissionDecisionReason": "This ships 4f2c9e1 to staging. Approve only if you own this release."
  }
}
```

The script learns what it is judging from JSON on standard input, where `.tool_name` identifies the tool (`mcp__deploy-prod__release`, for example) and `.tool_input` carries Claude's inputs, such as `version` and `ticket`. A script wired up like this is a `PreToolUse` hook.